scrypt is the function MCP Inspector v2 uses to stretch the key that encrypts its `secrets.json` file. Because derivation runs on every save, the Inspector keeps the scrypt cost low. A weak passphrase therefore gives no protection: anyone who holds the file can guess it offline, and quickly. The encryption guards a leaked file only when the key is high-entropy, such as a generated key.